To find out whether a restarting Kubernetes pod in a Claude Code self-hosted environment (public beta on Team and Enterprise plans) had a failed start, read what the runner printed in its previous run and look near the end for a `[runner:fatal]` or `error:` line. For a Deployment named `claude-runner` in the `claude-runners` namespace, this shows one pod's last run:

```bash
kubectl logs --previous -n claude-runners deploy/claude-runner
```

Substituting a pod's name for `deploy/claude-runner` shows that specific pod instead.